Cleaning the main prompt may leave part of the job undone when an agent on Claude Platform moves to a new model. Lines like "be maximally thorough," hand-rolled reasoning scratchpads, and rules that conflict with one another tend to turn up in other text as well. Two further places are worth including in the audit: tool descriptions and skills.